The complete message from a streamed request can be fetched below the `async with` block, not only within it, when using the Anthropic Python SDK. This holds as long as the loop inside the `client.messages.stream()` block read the stream all the way to its end. The call that retrieves it is `await stream.get_final_message()`.

```python
async with client.messages.stream(
    max_tokens=1024,
    messages=[{"role": "user", "content": "Name three rivers."}],
    model="claude-sonnet-5-6",
) as stream:
    async for event in stream:  # runs to the end, no break
        print(event.type)

message = await stream.get_final_message()
```

`client` here is an instance of `AsyncAnthropic`.